Kwame is the product manager for a note-taking bot that customers invite into their own calls. Those calls belong to the customers' accounts, and he wants to know whether any rule affects a bot that joins as an outsider.

One does. Under the heading "Authentication Requirements (2026 Update)", the Windows Meeting SDK reference in the partner-built Zoom plugin warns: "Beginning **March 2, 2026**, apps joining meetings outside their account must be authorized." The condition is that the meeting is outside the app's own account, which describes Kwame's bot.

The reference lists three ways to meet the requirement: the App Privilege Token (OBF), which it recommends for bots; the ZAK token, or Zoom Access Key; and the On Behalf Token for specific use cases. Kwame notes the March 2, 2026 date and asks his engineers which of the three the bot supplies.